# Glossary: vocabulary for model switches under Claude's preserved thinking

These terms describe Claude API conversations that replay `thinking` blocks while moving between Claude models.

**Model check.** The first test on a replayed block: whether the current model reads blocks from the model that produced it. An unreadable block is dropped, not rejected.

**Prefix check.** The second test: whether the conversation before the block is unchanged. A block that fails the model check never reaches it.

**Conversation record.** What a block's `signature` holds about the preceding conversation. When another model's blocks carry no such record, as observed with Claude Opus 5, a separate `system` prompt or tool set per model passes the prefix check.

**`model_binding_mismatch`.** The entry that appears on an older model's turns when the conversation was routed to a model unable to read its thinking.

**Reasoning lost by routing.** The report heading for those entries, counted in conversations and turns and shown beside prefix breaks. The owner settles it with a routing decision. It is not a harness bug, and editing history does not fix it.

**`model_drops=N` and `model_drop_turns`.** The preserved-thinking probe's counts of such drops, per turn and per conversation respectively, kept apart from the prefix-break count.

**`model_switch=A->B`.** The line that `prefix_diff.py`, the request-comparison script, prints for a pair in which the `model` field changed. That change is never printed as a MISMATCH.

**Switch-triggered bug.** A harness fault that a switch sets off. There are three kinds: (a) thinking blocks are stripped, or the history is rebuilt from what each model was shown; (b) a re-rendered `system` prompt or tool list persists past the switch; (c) the request has a shape that the target model does not accept.